Calculating the context window size from Claude beta Messages API usage data means choosing the right entry in `usage.iterations`, the per-iteration token breakdown. Simply taking the final entry can give a wrong result, because the final entry may record a compaction operation, whose tokens reflect only the summarizing request. The correct choice is the last entry of type `message`. An entry of type `compaction` should never be used for this calculation, regardless of whether it comes last.